When a Claude Tag Bundle is managed in claude.ai and is closed to changes through the API, a request to give it a new credential does not succeed. A credential here means a secret that Claude Tag adds to a session's requests to an outside service. The beta Create Bundle Credential endpoint answers such a request with HTTP 400, and the code under `error.details.error_code` is `bundle_on_call`.